At a freight brokerage, Noah is preparing an encryption key for a Workspace on Claude Platform on AWS. A friend whose company is not on that platform mentioned an extra value needed for key validation, and Noah cannot find his.

He does not have one. For organizations that are not on Claude Platform on AWS, the key configuration in Anthropic's customer-managed encryption key (CMEK) integration guide includes a separate value used during key validation. On Claude Platform on AWS there is no separate validation value.

Instead, the organization's own key is validated against the Workspace's own `compartment_id` when it is attached. That identifier of the encryption compartment is a read-only attribute of the `anthropic_workspace` resource in the Anthropic Terraform provider. If Noah's key policy uses the compartment condition, he adds the `compartment_id` value to it before attaching the key.